An operations manager learns that the only thing stopping her support bot from issuing an unapproved return is a capitalized sentence in its instructions. She asks what a reviewer would say about that.

The single loop plan in the support-desk example of Anthropic's single-agent-loop-kit repository ("as-tool" run, audited 2026-10-09) files such rules under hard limits that belong in a tool, and it found two. The first is `returns.md:15`: "NEVER create a return unless check_return_eligibility returned eligible: true". The `create_return` tool does not enforce it, so the prompt is the only guard.

The second is "never reveal a full address", written in both `account.md:4` and `router.md:20`. Because `get_account` and `update_shipping_address` both return the full address, the rule holds only as long as two prompts hold it.